Spend, clicks, conversions, cost per conversion and revenue are the figures in a weekly or monthly summary of Microsoft Advertising (Bing Ads) performance that one Claude marketplace plugin can write. The summary uses plain words and makes two comparisons, one with the target and one with the previous period. It is produced by `microsoft-results-recap`, a skill included in Microsoft Ads Skills by PaidSync.ai.